Ines runs platform engineering at a logistics firm, and each quarter she asks a colleague to screenshot the admin console to confirm which group of the company's own machines picks up cloud coding work by default. The Claude Compliance API can report this directly. She calls the endpoint that returns an organization's effective settings:

```
GET /v1/compliance/organizations/{organization_id}/settings
```

In the `settings` array she finds the entry named `claude_code_default_worker_pool_id`. It has `type: "string"`, and its `value` is the ID of the default pool of self-hosted runners for Claude Code cloud sessions. Administrators control it under "Default environment". Ines's script must accept null, because a string setting returns null when no value is configured. The organization has to sit within her API key's organization hierarchy, or the call returns 404.